**Sign-up from a connector: purpose and maturity**

Sign-up from a connector gives people with no account in a developer's application a way to create one with Claude at the point where they add the developer's connector. The capability belongs to signing in with Claude, which is a Beta Service, meaning prerelease software. Its endpoints, parameters and behavior can change during the beta, and it might not be suitable for production use.